The `component-patterns.md` file is a reference document in the plugin-structure skill of the plugin-dev plugin, published in the GitHub repository anthropics/claude-plugins-official. After describing ways to arrange commands, agents, skills, hooks and scripts inside a Claude Code plugin, it closes with a set of best practices for organizing those components. The best practices fall into five areas: naming, organization, scalability, maintainability and performance, and each area holds three recommendations.